Free-form articles from a sports-statistics site continue smoothly after hitting the length limit. Its season-data export, which forces Claude Opus 5.6's answer into a fixed structure, sometimes just stops with nothing to continue from.

Both features use Resumable Messages, in beta under the `resumption-2026-10-08` header, but enabling it doesn't guarantee a resumption token. Some requests pause at fewer points, for example those that include a strict tool or an output format. Such a request can stop, even at `max_tokens`, with no token at all.

The export code should therefore test for `stop_details.resumption` with the type `available` before resuming, and never infer a token from the stop reason. When there is none, it checks `stop_reason` and handles that value. Keeping any incomplete text also helps, in case the turn has to be continued without a token.